`rate_limit_id` is one of six fields on each entry from the Claude Rate Limits API endpoint `/v1/organizations/workspaces/{workspace_id}/rate_limits`. The others are `workspace_id`, `type` (set to `workspace_rate_limit`), `group`, `models` and `limits`. In Anthropic's example responses, `rate_limit_id` equals the `id` of the organization-level entry for the same group: `rlt_016qriyigbdebqkzhMujdHkX` appears in both places for the group labeled "Claude Opus 4.x". An organization entry's `id` differs for each organization, so matching across organizations uses the `id` inside `group` instead.